Priya maintains internal tooling for a logistics company and has written a few Claude Code slash commands, which are Markdown files with optional YAML frontmatter. Her next one needs to stop partway through, ask a teammate some questions, and act on the replies. She wants a written guide to that pattern.

The command-development skill in the plugin-dev plugin has one. In the GitHub repository anthropics/claude-plugins-official, it is the reference file titled "Interactive Command Patterns":

```
plugins/plugin-dev/skills/command-development/references/interactive-commands.md
```

The file describes itself as a guide to creating commands that gather user feedback and make decisions through the AskUserQuestion tool, which presents the user with questions and a short list of options. It covers when to choose the tool over command arguments, the tool's parameters, and templates for a basic setup command and a multi-stage workflow.